A retailer runs an overnight job in which Claude updates stock counts in a desktop inventory program. The developer wrote it as `while True`, and she worries that a stuck dialog box could keep the job calling the API until morning.

An agent loop for the computer use tool (`computer_toolset_20260801`), meaning the cycle of Claude requesting actions and the application returning results, should have two exits. One is task completion: Claude responds without requesting any tools. The other is a maximum iteration limit. In Anthropic's Python example, the limit defaults to 10:

```python
def sampling_loop(model, messages, max_iterations=10):
    for _ in range(max_iterations):
        ...  # call the API, run the tools, return early if none were requested
    return messages
```

The limit is a safeguard against infinite loops that could cause unexpected API costs. It is an argument of the application's own function, so she can pass another value for longer jobs.